Stored values are what a Claude Tag sync compares with its configuration. In the Claude Tag API (beta, Claude Enterprise only), the channel returned by an update lists the settings that the Slack channel stores and omits the inherited ones. An undeclared setting is cleared with `null`, written `None` in Python:

```python
client = anthropic.Anthropic()

channel = client.beta.organization.claude_tag.slack_channels.update(
    "slch_011CZkZmRt4vNq8sHbYw2KdX",
    settings={"instructions": None},
)
```

The client needs an Enterprise Admin API key in `ANTHROPIC_API_KEY`. Clearing a stored `false` can turn Claude on. Clearing a `restrict` guest policy can let Claude answer while a Slack guest is present.